Claude can't reach a newsroom's internal story database, and the logs show `IP validation failed`. A developer on deadline proposes allowing every address so the error goes away.

That message comes from `mcp-proxy`, the proxy in the Claude Enterprise MCP tunnel stack that connects to MCP servers. IP validation is the proxy's protection against server-side request forgery, an attack that tricks a server into connecting to destinations it shouldn't. Allowing `0.0.0.0/0` removes that protection, and so does setting `disable_ip_validation`.

The right response is to keep IP validation on and check the rejected address. It should be allowed only if it's legitimate, such as an address in a Kubernetes Service range outside the RFC 1918 private ranges. If the story database has such an address, the developer adds the narrowest covering range to `upstream.allowed_ips`, lists the private ranges that other servers use, and applies the change.